**Worked example: a SaaS product built on another company's model**

Suppose a legal team runs the vendor-ai-review skill, from the ai-governance-legal plugin in Anthropic's claude-for-legal repository, on the contract of a SaaS wrapper of Claude.

The stacked-vendor accountability check starts with the vendor's role. A wrapper is a deployer of someone else's model, unlike a model provider such as Anthropic, OpenAI, Google or Meta. The third category is a reseller of infrastructure-hosted foundation models, as in Anthropic-on-Bedrock, Claude-on-Vertex or OpenAI-on-Azure. Deployers and resellers both put two sets of terms in play, the reviewed contract and the upstream provider's, and these are not to be read in isolation.

Claude is then told to settle three points:

- (a) whose terms govern training on inputs, retention and safety;
- (b) who is contractually liable for model behavior;
- (c) whether an upstream commitment such as "no training on inputs" flows down to the team or binds only the wrapper and its provider.

If one party's clause disclaims responsibility for the other, it gets flagged, along with whether the counter-party's contract closes the gap.

The finding is written in this format:

```
[Term name]
🟢 / 🟡 / 🟠 / 🔴
Vendor says: [summary of what the contract actually says]
Our position: [from the playbook]
Gap: [specific delta — or "Aligned"]
Proposed fix: [specific redline language, or "escalate — outside fallback"]
```

The rating depends on the team's playbook of contract positions. Language at or better than the standard position is 🟢 Aligned. A 🟡 Note is worse than standard yet within fallback, raised for awareness without blocking. A 🟠 Significant finding is outside standard, within fallback, and needs a redline before signing. Anything outside fallback is 🔴 Critical: it is escalated per the playbook, and deployment should not proceed until it is resolved.